A wedding-planning assistant built on the Claude API books vendor meetings through a calendar service. One afternoon the service rejects a malformed date, the exception escapes the developer's code, and the whole chat session dies with a stack trace.

The fix belongs in the tool-use loop, the code that runs the tools Claude requests and returns their results. Tools fail routinely: a date is badly formed, or an invitation list exceeds what the calendar allows. Instead of letting the process crash, catch the failure and report it to Claude in a `tool_result` block with `is_error: true`, putting the error message in `content`. In Python, where `block` is Claude's `tool_use` request and `exc` is the caught exception:

```python
{
    "type": "tool_result",
    "tool_use_id": block.id,
    "content": str(exc),
    "is_error": True,
}
```

The loop sends this block back in the next user message, and the conversation carries on.